To see who belongs to an organization on the Claude platform, send `GET /v1/organizations/users`; that request is called List Users. When the user ID is already known and only that one member is wanted, `GET /v1/organizations/users/{user_id}` does the job, and it goes by the name Get User. Both belong to the beta organization Users API.